**Reviewer says my Agent Skill entry is incomplete without `version`. Right or wrong?**

*Here's what I send in `container.skills` on the Claude Messages API:*

```python
{"type": "anthropic", "skill_id": "xlsx"}
```

Your entry is complete as written. An Agent Skill entry has two mandatory fields, `type` and `skill_id`, and yours has both. The first says where the Skill comes from, and the second says which Skill it is. `version` is the optional third field. Your reviewer has a point only if the team wants the request pinned to one specific version of the Skill, which is what the field is for. In that case, add it:

```python
{"type": "anthropic", "skill_id": "xlsx", "version": "latest"}
```

and swap `latest` for a specific version value to pin. The same rule applies to custom Skills that you upload.